**Q: My understanding is that Claude Code Action has a flag that makes an inline review comment show up on the PR right away, instead of being held until the end of the session. Is that correct?**

That's correct. Inline comments in Claude Code Action are created with the `mcp__github_inline_comment__create_inline_comment` tool, and passing `confirmed: true` to that tool posts the comment immediately. Without it, the comment is buffered and classified after the session ends.

Because `confirmed: true` is passed to the tool, the automatic review example in the Claude Code Action solutions guide asks for it in the prompt text:

```yaml
prompt: |
  Use `mcp__github_inline_comment__create_inline_comment` (with `confirmed: true`) to highlight specific code issues.
```